**Q: Reviewing dependencies for a Java service and a PHP site that both need Claude. What are the coordinates, and what coding style should my team expect?**

The Anthropic Java SDK's coordinates are `com.anthropic:anthropic-java`, and the latest version is `3.27.0`. It follows the builder pattern and handles asynchronous work with `CompletableFuture`. The Anthropic PHP SDK is on Packagist as `anthropic-ai/sdk`, at latest version `1.25.0`, and it is built around value objects together with the builder pattern. Builders are therefore the common thread between the two codebases. Both packages are official, general-purpose clients for the Messages API.